A real-estate listings platform is spread over three clouds after years of acquisitions, and a contractor with read-only logins offers to prove to Anthropic that all of it belongs to the company. The scope fits, but the person doesn't. Anthropic's linked cloud accounts accept three kinds of account: an AWS account, a Google Cloud project, and an Azure subscription. Ownership is shown by a short setup that runs in the cloud, and only someone who administers the account can run it. That restriction is why the link counts as evidence. The company enters each ID in the Verification Portal, hands the setup to an actual admin of each account, and lets the portal check the outcome. One exception applies on Azure: when the company's customers use Claude through its product on Claude in Microsoft Foundry, the Anthropic account team links the Foundry organization.